**A runner that can't start under Docker Compose**

Suppose a Claude Code self-hosted runner, the process you deploy to run cloud sessions in a self-hosted environment (public beta; Team and Enterprise plans), exits every time it launches. Under the Docker Compose recipe, the attempts get further apart instead of repeating in a tight loop. The gap grows with each exit until it reaches a ceiling. That spacing is Docker's own handling of a container that keeps exiting, applied to the policy that the recipe's `claude-runner` service declares:

```yaml
    restart: always
```